# "I fixed it and it still fails": waiting times in linked billing

Some corrections in linked billing, the beta Claude Platform OAuth feature that bills Claude API requests to a customer's organization, don't apply at once. These are three waits to expect.

**About 10 minutes: a profile update.** If Anthropic has limited your organization to billing customers, a user profile needs an `access_type` of `passthrough`, or requests get 403 `linked_billing_required`. After you update the profile with `"access_type": "passthrough"`, allow about 10 minutes.

**Some time: a credit purchase.** Two customers can be sent to the Billing page of the Claude Console. One linked before setting up billing and gets 403 `user_profile_not_billable`. The other has billing set up but had no credit when the request arrived, and gets 402 `linked_organization_spend_limit_reached`. After either buys credits, the purchase can take some time to apply. Try again later if one of the two errors returns.

**Until next month: the testing ceiling.** While your app isn't live, $50 USD is the highest a spend cap can go. A 402 `linked_organization_spend_limit_reached` at that amount lasts until the next month begins (UTC).

Waiting doesn't help when the wrong thing was changed. The spend limit response never says which limit applies, so a person with the Admin or Billing role at the customer should review all three:

- the cap for your app under Linked platforms, which replaces their default cap for all linked platforms once it's set
- the organization's monthly limit under Spend limits
- the credit balance, bearing in mind that some credits can't pay for these requests, so a balance above $0 USD doesn't clear credits as the cause